An item in a personal benchmark for Claude has two parts. One is the input: the actual material that Claude works on, such as a paragraph from a draft, written out in full. The other is "what good looks like," meaning the passing criteria that describe a passing answer. The Claude Academy course "AI Fluency for Scientists" (beta) uses this two-part structure for all five items of its benchmark.